Advanced Features is the one group in the Python MCP quality checklist of Anthropic's mcp-builder skill that is labelled "where applicable". It has five items. Context injection is used for logging, progress or elicitation. Resources are registered for appropriate data endpoints. Lifespan management is implemented for persistent connections. Structured output types such as TypedDict and Pydantic models are used. An appropriate transport, stdio or streamable HTTP, is configured; FastMCP defaults to stdio, and streamable HTTP is selected like this:

```python
mcp.run(transport="streamable_http", port=8000)
```